Claude Fable 5.2's thinking-block compatibility runs one way. It reads thinking blocks produced by earlier models on the Claude API and, where offered, Google Cloud Vertex AI. In the reverse direction, no model released before it can read its blocks, and Claude Fable 5.1 is among those. An account restriction applies as well: blocks from Claude Fable 5.2 work only in the account that produced them or in one linked to it.